**A worker in a second project can't pick up the turn**

A real estate platform produces long neighborhood reports with `claude-opus-4-8` on Claude Models on Google Cloud (Google managed). Its web app lives in one Google Cloud project, and the developer plans for background workers to finish interrupted reports by calling Claude through another project.

The reports use Resumable Messages, a beta feature enabled with the header `resumption-2026-10-08`. A paused turn can return a resumption token, which a follow-up request sends to continue. Each token has a scope: ordinarily, only the organization and workspace that received it can use it. On the Google-managed platform, the Google Cloud project stands in for both the organization and the workspace.

Her two-project plan therefore won't work. The workers have to send the resuming request through the same project that received the token, within 24 hours of the response that returned it.